A localization engineer runs a Claude Code workflow that launches a dozen agents, one per language, all beginning with the same long instructions. She notices that they no longer start at the same instant and looks for what is holding some of them back.

The spacing is a cost optimization. Claude Code 2.1.229 (August 12, 2026) improved workflow fan-outs, where a workflow spawns several sibling agents, by staggering siblings that share the same prompt prefix. Later agents then read the cached prefix instead of paying for it again. If she prefers no stagger, this environment variable setting disables it:

```
CLAUDE_CODE_WORKFLOW_PREFIX_STAGGER_MS=0
```

Disabling it gives up the head start that lets later agents read the cached prefix.